**I'm new to this and not sure I see the point. Why would anyone connect Attio to Claude when they could just open Attio?**

The reason given in Attio's Claude marketplace listing is avoiding the jump between applications. It puts the aim this way: "Make Attio a seamless part of your AI workflow, so you can manage relationships and close deals faster without switching tools." The claim about closing deals faster is the listing's own. The idea is that someone already working in Claude can look up a contact, log a meeting note or create a follow-up task in the Attio CRM from there, without moving to a separate tool to do it.